**`last_id`, `first_id` and `has_more` in List API Keys (Claude API)**

`last_id` in a response from `GET /v1/organizations/api_keys` is the last ID in the `data` list, and it can be passed as the `after_id` query parameter to get the next page. `first_id` is the first ID in `data` and can be passed as `before_id` for the previous page. `has_more` indicates whether more results exist in the requested page direction.

```bash
# LAST_ID holds last_id from the previous response
curl "https://api.anthropic.com/v1/organizations/api_keys?after_id=$LAST_ID" \
    -H 'anthropic-version: 2026-10-21' \
    -H "Authorization: Bearer $ANTHROPIC_API_KEY"
```